During live coding workshops, Svetlana's tool has Claude write out long example files while a room of students waits. The text arrives more slowly than she would like, and she wants more tokens produced each second.

Fast mode in the Claude Messages API (`POST /v1/messages`) targets that number. The optional `speed` parameter is the inference speed mode for a request and accepts `"standard"` or `"fast"`. The value `"fast"` enables high output-tokens-per-second inference:

```json
{"speed": "fast"}
```

One condition applies: some models require the `fast-mode-2026-02-01` beta header when `speed` is `"fast"`. The requirement differs by model, so Svetlana checks whether the model in her `model` field is one of them and sends the header if it is. For background tasks where nobody is waiting, she sets `speed` to `"standard"`.